A language school suspended its Claude prompt screening over the summer by disabling the feature at the organization level. In autumn the developer re-enabled it, but the scanning service received nothing.

Inference hooks, available only to Claude Enterprise organizations, have two levels of off. The school used the broader one: **Allow for your organization**, in the **Data and privacy** settings in claude.ai. Turning it off stops all checks and makes the Inference hooks settings unavailable until it is turned on again.

Turning it back on always forces **Enforce verdicts** off, and in that state the AI security server, which returns allow or deny verdicts, is never contacted. It also clears a tripped circuit breaker, the mechanism that halts enforcement after sustained server failures. To resume screening, open the Inference hooks settings page and turn **Enforce verdicts** on.